`blocked_domains` cannot be used to name local or numeric targets on the Claude Managed Agents tools `web_search` and `web_fetch`, and `allowed_domains` cannot either. Rejected entries include an IP address in any form, `localhost`, a single-label name like `intranet`, and hosts ending in `.localhost`, `.local`, `.internal`, `.localdomain` or `.invalid`. Bare top-level domains and registry suffixes, such as `com` and `co.uk`, are refused too. The 400 error names the list and the zero-based index, as in `allowed_domains.0: IP addresses are not supported...`.